**A router that alternates between Sonnet and Opus tiers**

Picture a router that sends easy turns to a Sonnet model and hard ones to Claude Opus 5.5 within one conversation. On hard turns, Claude Opus 5.5 sees the Sonnet model's earlier thinking; an observation on the Claude API dated 2026-10-14 returned an empty `input_transformations` list (`[]`) for that switch. On easy turns, the Opus thinking goes unread, and the same would be true of thinking from Claude Opus 5, Claude Fable or Claude Mythos models. This one-way pattern describes Claude Sonnet 5.5.